For nearly four months, two web addresses were set to serve the same developer console. The overlap was announced on September 16, 2025 and was to last until January 12, 2026, after which visitors to console.anthropic.com would be redirected automatically to platform.claude.com. The overlap came from the Claude rebrand, which replaced the name Anthropic Console with Claude Console.